A recipe-chat developer has one huge log mixing thousands of Claude API requests from different users. She wants to learn why Claude Mythos 5.2 loses earlier reasoning, and wonders how much traffic she needs and how to lay it out.

The behavior involved is preserved thinking: on Claude Mythos 5.2, editing an earlier turn invalidates the `thinking` blocks after it. For this investigation, captures are stored as one conversation per `.jsonl` file, with one request body per line, in send order. Ten to thirty conversations are enough. Each file can go to the diff script, which compares consecutive requests:

```text
python3 shared/preserved-thinking-migration/prefix_diff.py captures/conversation-0001.jsonl
```

The same files have a second use. They serve as the test slice that is replayed against the API to obtain its own diagnosis, so she collects the set only once.